**`profile_operation_in_progress`**

`profile_operation_in_progress` is the error that Anthropic Sandbox Runtime (srt) on Windows (alpha) gives a session or command that tries to start while a profile grant or forget is running. Those operations take half a minute to many minutes on a large profile, and the starting session does not wait them out. It fails at once where it asks for the grant's status, and after about three seconds where it waits for the lock.